Text from an Agent Skill's frontmatter ends up inside Claude's system prompt, so its voice matters. A line that begins "I can help you process Excel files" or "You can use this to process Excel files" brings in an inconsistent point of view, and that can cause discovery problems for the Skill. Rewriting the line without "I" or "you" fixes it: "Processes Excel files and generates reports". The injected text is the `description` field of `SKILL.md`, and the rule is to always write it in third person.